`/claude-api user-profiles` helps modify a codebase so that it creates user profiles and attributes requests for end customers, meaning the people who use Claude through the developer's product. It is one of the Messages API subcommands of the `claude-api` Agent Skill. The subcommand is part of the skill as bundled with the latest version of Claude Code.

```text
/claude-api user-profiles
```